**The `region` field of `BetaBrowserZoomInput`**

`region` is the field of `BetaBrowserZoomInput`, the input for the browser toolset's `zoom` tool in the Claude beta Messages API, that sets which area of the viewport is cropped. It is an array of exactly four numbers in the order [x0, y0, x1, y1], expressed in viewport pixels. Those coordinates share the viewport-pixel space of a full screenshot.

```json
{
  "region": [100, 50, 400, 250]
}
```